Carlos has written a few scripts that should run at set points in the life of a Claude Code cloud session on his company's machines, such as when a session ends. He copied them into the image, but nothing calls them.

These are lifecycle hook scripts, and the self-hosted runner has to be told where they are. The runner is the process that executes cloud sessions on your Linux or macOS hosts in a self-hosted environment, a public beta on Team and Enterprise plans. `--hooks-dir <path>` sets the directory of lifecycle hook scripts, and it is unset by default.

```bash
claude self-hosted-runner \
  --environment-secret-file /etc/runner/secret \
  --hooks-dir /opt/runner/hooks
```

Setting `SELF_HOSTED_RUNNER_HOOKS_DIR=/opt/runner/hooks` does the same job. If Carlos supplies both, the runner uses the flag's value.